Every Monday, Priya exports the weekend's candle orders from her shop into a spreadsheet, then types each shipment in by hand. She wonders whether something could work from the whole file at once, and whether it could also cover the other chores around sending parcels.

Shippo, a plugin listed in the Claude marketplace at claude.com/marketplace/plugins/shippo, is made for shipping packages. Its listing names six capabilities: multi-carrier rate shopping (comparing prices among delivery companies), label generation, package tracking, address validation, customs declarations, and batch processing from CSV files. The last item matches Priya's problem, because CSV is a plain comma-separated format for tabular data such as an order list. She can save her orders as a CSV file and have Shippo process them as a batch. The same plugin also covers comparing rates beforehand and tracking packages afterwards.